**Troubleshooting: moving MCP code to protocol version 2026-07-28**

**Problem: the client still relies on an HTTP GET endpoint for server notifications.**
In the 2026-07-28 version of the Model Context Protocol (MCP), the `subscriptions/listen` request takes the place of that earlier endpoint. The client sends it to open a long-lived channel, and notifications that fall outside the context of a specific request arrive there. The replacement also makes behavior consistent between the HTTP and STDIO transports.

**Problem: the listen message was written without an `id`.**
`SubscriptionsListenRequest` is a JSON-RPC request, not a notification, so `id` is required along with three other fields. Compare the message against the interface:

```ts
interface SubscriptionsListenRequest {
  jsonrpc: "2.0";
  id: RequestId;
  method: "subscriptions/listen";
  params: SubscriptionsListenRequestParams;
}
```

None of the four is optional. Check that `jsonrpc` is exactly `"2.0"`, that `method` is exactly `"subscriptions/listen"`, and that `params` is present.

**Problem: it is unclear whether the server's `logging` capability is still valid.**
A server includes `logging` in `ServerCapabilities`, the object listing its supported features, when it supports sending log messages to the client. The smallest declaration is `{ "logging": {} }`. SEP-2577 deprecates the capability as of protocol version 2026-07-28. Deprecated does not mean removed: the field remains in the specification for a minimum of twelve months, and the deprecated features registry is the place to look it up.